**Q: A reviewer left comments on a pull request that Claude Code opened for me, and I want to get back to that session. I heard you can look it up by the PR link, but only for github.com. Is that so?**

The lookup exists, but it isn't limited to github.com. Since Claude Code 2.1.122, pasting a PR (pull request) URL into the `/resume` search box finds the session that created that PR. It works with four hosts: GitHub, GitHub Enterprise, GitLab and Bitbucket. Open `/resume`, paste the URL into the search box, and Claude Code locates the session that created the pull request.